# Five mistaken beliefs about Claude Sonnet 5.6

**"Production should pin the dated version."** There is none to pin. Claude Sonnet 5.6 has one fixed ID on the Claude API, `claude-sonnet-5-6`, without a date suffix and without a separate alias.

**"Leaving out `thinking` means no thinking."** On Claude Sonnet 5.6, thinking is always on, even when a request never mentions it. That is the biggest change for code written for Claude Sonnet 4.6, Claude Sonnet 4.5, Claude Sonnet 4 or Claude Haiku 4.5. Code from Claude Sonnet 5.5, Claude Sonnet 5 or Claude Haiku 5.5 meets the same rule from the other side: thinking can't be disabled, and a request that turns it off gets a 400 `invalid_request_error`.

**"The effort level carries over."** Effort is the request parameter that controls how much the model thinks. Claude Sonnet 5.5 and Claude Sonnet 5 default to `high`, while Claude Sonnet 5.6 defaults to `medium`. A request that relied on the old default has to set `output_config={"effort": "high"}` (Python) to stay at that level.

**"A newer model always has a higher rate."** It depends on the starting point. The per-token price equals that of Claude Sonnet 5.5, and input and output prices match Claude Sonnet 5. Only against Claude Haiku 5.5 and Claude Haiku 4.5 is the rate higher.

**"A lower rate cuts the bill in proportion."** Claude Sonnet 5.6 is cheaper per token than Claude Sonnet 4.6, 4.5 and 4, yet identical text turns into about 30 percent more tokens. A document that counted 10,000 tokens there counts roughly 13,000 here. From Claude Haiku 4.5, that same growth of about 30 percent arrives together with the higher rate.